A Claude Code dashboard that charts only `"input"` tokens misses everything that passed through the prompt cache, because cache reads land in `"cacheRead"` and cache writes land in `"cacheCreation"`. Five-minute and one-hour cache writes are added together in that write figure rather than given separate values. With `"output"` as the fourth option, these are the possible values of the `type` attribute on the OpenTelemetry metric `claude_code.token.usage`.